**Attachment entries that have no size or checksum**

A parser for claude.ai project attachments shouldn't expect identical fields on every entry. In Anthropic's example response for the Claude Enterprise Compliance API, the uploaded PDF (`project_file`) reports `"size_bytes": 482133` and an `md5` value, but the text document (`project_doc`) has neither. The two entries share `id`, `created_at`, `filename`, `mime_type`, and `type`. They sit in a `data` array, next to the pagination fields `has_more` and `next_page`, in the response of List project attachments.